A news-clipping service notices that its session spending climbs quickly during large sweeps, but the batch progress events it logs contain no numbers to explain why.

Those sweeps are dynamic workflow runs in Claude Managed Agents (beta), in which the agent divides many-piece work among threads. Every model request a run makes counts toward the session's usage and its budget. The run events carry no usage figures, so the log will never show them. Each of the run's threads reports its own `usage` instead, and the thread endpoints let you inspect them. With the Python SDK:

```python
threads = client.beta.sessions.threads.list(session_id)
thread = client.beta.sessions.threads.retrieve(thread_id, session_id=session_id)
```

Size the session's budget with its runs included, and remember that the budget's amount is in cents: "500" is $5.